Technicians using an aquarium-maintenance app complain that its agent gives sensible but generic advice and ignores the company's step-by-step method for cycling a new saltwater tank. The developer wants that method packaged once, reused across agents, and applied without anyone having to ask for it by name.

Skills in Claude Managed Agents (beta, header `managed-agents-2026-04-01`) match that need. A skill is a reusable, filesystem-based resource holding the workflows, context and best practices of a domain, and it turns a general-purpose agent into a specialist. The tank method would become a custom skill: a directory with a `SKILL.md` file and supporting files, uploaded to the workspace and attached in the agent's `skills` array.

No trigger code is required. All skills work the same way, whether pre-built or custom: the agent uses them automatically when they are relevant to the task at hand.